To shut off all ports on a host when blocking it for Claude in Slack, enter no ports at all: an empty **Ports (optional)** field makes a Claude Tag domain block apply to every port. To cover a host's subdomains, type a wildcard like `*.example.com` into the **Domain** field, which holds the hostname being blocked. That wildcard leaves the bare `example.com` outside the block.